Halfway through a debugging session, Lucía, a game developer, switches models in Claude Code and gets:

```text
API Error: 400 Claude Code 2.1.219 does not support this model; version 2.1.255 or newer is required. Run 'claude update', or update the Claude desktop app, then try again.
```

She would rather not stop to update and start over. This is the per-model wording of the `claude_code_version_too_old` error, so she can keep working in the current session by moving to another model. In the CLI she runs `/model`.

Applications built on the Agent SDK have the same way out. With the TypeScript SDK, call `setModel()` on the `Query` object in streaming input mode. With the Python SDK, call `set_model()` on `ClaudeSDKClient`. To use the refused model, Lucía updates Claude Code later and starts a new session. If the message names her organization instead, she has to update before continuing.